**A limit-style lever that reaches the ordinary task**

Enforced stops such as task timeouts are judged on the worst case and seldom shift p50 or p90 (median and 90th-percentile latency) when set above healthy needs. A Claude API developer who wants ordinary tasks to finish sooner, along with the slowest ones, can change the prompt in two ways. The first is to state that time matters. The second is to show the model the elapsed time as the task proceeds.